Before a demo, a developer on a fitness-coaching product wants the actual text his agent saved about a test user's workout goals. Knowing which files exist is not enough, because he plans to put the notes on screen.

The notes live in a memory store, the persistent container of text files that Claude Managed Agents mounts into a session. In the Python SDK he lists the store's memories and passes `view="full"`, the argument that includes file content in the response:

```python
from anthropic import Anthropic

client = Anthropic()

page = client.beta.memory_stores.memories.list(
    store.id,
    view="full",
)
```

The first argument is the store's ID, which begins with `memstore_`. Memory store methods need a recent SDK release (the Claude Cookbook example installs `anthropic>=0.91.0`) and an API key with access to the Managed Agents beta. The feature is in public beta, and the API may change before general availability.